**Files that end up in the output**

A font, an icon, a template, an image, boilerplate code or a sample document is something Claude copies or modifies for a final product, with no intention that it be read into context. Keeping such output resources apart from a skill's documentation lets Claude use them without loading them. Examples in the skill-creator guide, preserved in the plugin-dev plugin for Claude Code, include `assets/font.ttf` for typography and `assets/frontend-template/` for HTML/React boilerplate. The directory for this purpose is `assets/`.